**After moving from an older Claude model to Claude 4.7, my token counts rose noticeably even though the prompts haven't changed. Is something broken?**

A rise like that is expected. Claude 4.7 and later models use a newer tokenizer, the component that turns text into tokens (the small units a model processes). Claude Mythos Preview uses it too. For the same text, this tokenizer yields approximately 30 percent more tokens than earlier Claude models do. As a rough illustration, a prompt that came to 1,000 tokens on an earlier model would land near 1,300. The 30 percent figure is approximate, so use token counting with your target model when you need the exact number.